A Slack discussion may already be many replies long before anyone thinks to bring Claude in. Typing `@Claude` at that point still works with the history: the message that started the thread and the replies posted before the mention are handed over as context, and the thread's messages are readable to it. The product that behaves this way is Claude Tag, Anthropic's Claude working in your Slack workspace.